A question about an event from July 2025 lands between two dates for Claude Opus 4.6. It falls before August 2025, the model's training data cutoff, yet after May 2025, the point through which the model's knowledge is most extensive and reliable. That earlier date, May 2025, is what Anthropic calls the reliable knowledge cutoff of Claude Opus 4.6.